**Q: What goes in the judge prompt?**

In Claude Academy's example eval for Meridian, a fictional consultancy that extracts the top risk from monthly project reports, the prompt for the LLM judge (the second model that decides whether an answer is right) holds three things. The first is the original report. The second is the answer that the tested model produced. The third is the rubric, meaning the written rules for what counts as correct and incorrect. Each of the three sits inside its own XML tags, which makes the judge less likely to confuse one with another, such as reading the model's answer as part of the report. The expected answer that a person wrote is deliberately left out.